**`provider_config` and `user_profile_id` across SDK languages**

`provider_config` and `user_profile_id`, two fields of the external storage create call (`POST /v1/organizations/external_storage`) for Enterprise Frontier Safeguards (EFS) on Claude Platform, are spelled differently in four SDKs. Java and PHP agree on the first field and differ on the second.

| Language | `provider_config` | `user_profile_id` |
| --- | --- | --- |
| Java | `providerConfig` | `userProfileId` |
| PHP | `providerConfig` | `userProfileID` |
| C# | `ProviderConfig` | `UserProfileID` |
| Go | `ProviderConfig` | `UserProfileID` |